Sofia, a bioinformatics researcher, has connected Claude Code to a server whose tools run slow analyses. Some calls take many minutes, and she wants to keep using her session while they finish.

Claude Code 2.1.212 handled this for MCP tool calls, the calls made to tools on a connected MCP server. A call running longer than 2 minutes moves to the background automatically, so the session stays usable. Sofia does not need to do anything to get the 2-minute behavior.

If the threshold does not suit her work, one variable controls it:

```
CLAUDE_CODE_MCP_AUTO_BACKGROUND_MS
```

It configures the threshold at which a call is moved, and it can also disable the behavior. Sofia can use it to have slow calls move sooner or later than 2 minutes, or to stop them from moving automatically.